**Q: My MCP server reads only the first item in a sampling result's content, since it's one tool call per response. Safe?**

It isn't. A single result from a Model Context Protocol `sampling/createMessage` request can hold several `tool_use` blocks, each with its own `id`. A question about the weather in Paris and London can produce this `content`:

```json
[
  { "type": "tool_use", "id": "call_abc123", "name": "get_weather", "input": { "city": "Paris" } },
  { "type": "tool_use", "id": "call_def456", "name": "get_weather", "input": { "city": "London" } }
]
```

Both blocks name the same tool, and the ids `call_abc123` and `call_def456` keep them apart. Iterate over the whole array, because every tool use MUST be matched by a tool result in the next user message. Sampling is deprecated as of protocol version `2026-07-28`, and new implementations SHOULD NOT adopt it.